`access.json`, the config file of the Telegram plugin for Claude Code, has eight top-level keys: `dmPolicy`, `allowFrom`, `groups`, `mentionPatterns`, `ackReaction`, `replyToMode`, `textChunkLimit` and `chunkMode`. It is stored at `~/.claude/channels/telegram/access.json`. The plugin's example config fills them in as follows:

```jsonc
{
  "dmPolicy": "pairing",
  "allowFrom": ["412587349"],
  "groups": {
    "-1001654782309": {
      "requireMention": true,
      "allowFrom": []
    }
  },
  "mentionPatterns": ["^hey claude\\b"],
  "ackReaction": "👀",
  "replyToMode": "first",
  "textChunkLimit": 4096,
  "chunkMode": "newline"
}
```